**Q: How do I attach MCP servers to a Claude API call, and is there a cap?**

Use the `mcp_servers` array in the beta Messages API (`POST /v1/messages`). It lists the MCP servers to use in that request and holds at most 20 entries.

Every entry needs `type: "url"`, a `name` and a `url`. Two fields are optional: `authorization_token`, a string, and `tool_configuration`, an object that can contain `allowed_tools` (an array of strings) and `enabled` (a boolean).

```json
{
  "mcp_servers": [
    {
      "type": "url",
      "name": "inventory",
      "url": "https://example.com/mcp",
      "authorization_token": "<token>",
      "tool_configuration": {
        "enabled": true,
        "allowed_tools": ["lookup_item"]
      }
    }
  ]
}
```

The server name, URL and tool name above are examples; replace them with your server's values.